A specific goal is what Claude Academy's AI Fluency for Small Businesses course asks for when you state the aim of an AI data analysis. The course contrasts two wordings: "understand why repeat bookings dropped last quarter" beats "analyze my sales data." The goal is the first item in the brief, the notes you write for yourself before opening an AI tool.